`stop_reason` takes the value `"compaction"` when on-demand compaction, the Claude API beta that summarizes a conversation at the application's request (header `compact-2026-09-04`), has produced its summary. The rest of the response envelope is that of an ordinary assistant message:

```json
{
  "type": "message",
  "role": "assistant",
  "stop_reason": "compaction"
}
```

This excerpt omits the other fields, including `content`, which holds the single `compaction` block with the summary.